**Q: The referral packets from the anthropics/healthcare fraud-detection skill show exposure in dollars. Which reference table is behind those amounts?**

A: Exposure dollars are computed from the `pfs` table, which holds the RVU file of the CMS Physician Fee Schedule (PFS). It arrives as a zip, with a cadence that the skill's `REFERENCE-DATA.md` lists as "annual+":

```
cms.gov/files/zip/rvu{yy}{q}-updated-MM-DD-YYYY.zip
```

The date suffix at the end of the filename is unpredictable. For that reason the PFS RVU page on the CMS site has to be re-probed to find the current name.